Holding off on uploads is correct while the Claude Plugins API shows no usable content scan result for any scanned version of a plugin. Recheck for a period that you set yourself; 1 hour is an example. What follows depends on the past: a plugin with an earlier `pass` or `warn` version waits and is checked again later, while a plugin that never had one gets a new scan. The reason value behind this procedure is `scan_unavailable` (hyphens replace underscores under the `ce-plugins-2026-09-01` beta).